**Where a Bedrock memory store keeps its memories**

The place where an Amazon Bedrock memory store (a named container for agent memories) keeps its memories is fixed and does not change. Terraform users can read it through the public beta Anthropic Terraform provider, whose `anthropic_beta_bedrock_memory_store` data source reports it in the read-only attribute `backend`. Only one attribute is nested inside, `backend.managed`, and no fields are listed under it in the schema.